**Reading the state of a deployment after unpausing it**

After a Managed Agents deployment is unpaused through the beta Claude API, the response body shows its state. In Anthropic's example of a 200 reply, `status` reads `"active"`, `paused_reason` is `null`, and `type` is `"deployment"`. These fields belong to the deployment object that the Unpause Deployment endpoint sends back, whose type name is `BetaManagedAgentsDeployment`. The call that produces it is `POST /v1/deployments/{deployment_id}/unpause`.